For months a bakery chain's production planner never stored anything between Claude API requests, and that worked. Once Claude began writing scripts that look up flour stock through the chain's own tool, the request carrying the lookup result started getting rejected.

Programmatic tool calling, which needs the `code_execution_20260120` or later code execution tool, runs Claude's script in a container. Reusing that container is usually a choice: pass an earlier ID to keep state, or omit it and the request gets a new container. One request offers no choice. While a programmatic call is waiting for the client's result, the API refuses a request without the container ID. In Python, with `messages` holding the history plus the `tool_result` and `tools` holding the original tool list:

```python
response = client.messages.create(
    model="claude-opus-5-6",
    max_tokens=4096,
    container="container_xyz789",  # ID from the paused response
    messages=messages,
    tools=tools,
)
```